**Q: Someone on my team pasted our MCP tunnel's connect token into a public repo. Do I just do the normal rotation? It's an old research preview tunnel, if that matters.**

Don't use the normal rotation here. For MCP tunnels in Claude Enterprise, the routine replacement of a connect token (the credential that the tunnel client reads at startup) keeps the old token active while each install switches to a new one. A leaked token has its own procedure, "respond to the leaked credential", and you follow that one instead.

The tunnel's age changes nothing. Even on a research preview tunnel, a leaked connect token is handled with the leaked-credential procedure and not with routine replacement.